# Code review: a Python launcher for self-hosted sessions

The pull request adds a Python SDK script that starts a Claude Managed Agents session on a `self_hosted` environment, where tool calls run on a worker process in our own infrastructure.

```python
# Stable feature, Claude API only. Nothing is kept after the run.
session = client.beta.sessions.create(
    agent=agent_id,
    environment_id=environment_id,
)
```

The call itself is correct. The comment above it makes three claims that need fixing.

**"Stable feature."** Self-hosted sandboxes are in beta, and that holds on every model. The required beta header is `managed-agents-2026-04-01`. Beta headers are how the platform opens up experimental features and new model capabilities before they join the standard API, so please name the header in the comment.

**"Claude API only."** The Managed Agents API offers self-hosted sandboxes on the Claude API and also on Claude Platform on AWS, in both cases with beta status and for all models. Claude Models on Google Cloud (Anthropic managed) has them in beta too, provided you write your own worker.

**"Nothing is kept after the run."** The line creates a session, and sessions are stateful resources. The transcript remains until you delete it, even though the tools ran on our host. The data handling status covers `/v1/agents`, `/v1/sessions`, and `/v1/environments`: not eligible for HIPAA, and not eligible for zero data retention (ZDR) unless you run self-hosted Managed Agents under Legacy ZDR.

Suggested replacement:

```python
# Beta (header: managed-agents-2026-04-01).
# The session transcript persists until deleted.
session = client.beta.sessions.create(
    agent=agent_id,
    environment_id=environment_id,
)
```